**I'm curious about the business side. What let Otter roll Claude out broadly, and why does it keep picking Claude when it builds something new?**

Anthropic's case study on Otter, the AI Meeting Assistant, answers both parts. On the rollout, it says the combination of Claude's technical capabilities and competitive pricing made enterprise-wide deployment feasible. On new work, it says Otter uses Claude for many new features because Claude allows quick experimentation. It also gives Otter an easy way to gather customer feedback on whether a given feature may be useful or not. The case study says "many" new features, which is not a claim that every new Otter feature runs on Claude.